**Claude can't use our internal MCP server's tools, and the networking and app teams are blaming each other. We use an MCP tunnel in Claude Enterprise. Who's right?**

The logs of the tunnel stack (the components you deployed for the tunnel) can settle it. A handful of commands, run on every install, reveal whether the connection, the certificate, or your MCP server is responsible. Two logs carry the evidence: `tunnel-client`, which records whether Anthropic accepted the connect token, and `mcp-proxy`, which records TLS handshake failures and your server's response status. Run the commands on each install rather than just one. For a research preview tunnel in claude.ai, these checks apply only on release 3.0.0 or later.